**Two jobs, two keys: how should I scope each?**

*We're splitting our Claude Enterprise tooling into an exporter and a separate cleanup job that removes content. I was going to give the first key read and the second key delete only.*

Your exporter plan is right, but the cleanup key needs one more scope. A Compliance Access Key that only retrieves chats, files, projects and attachments through the Compliance API needs `read:compliance_user_data` and nothing else.

The delete endpoints require `delete:compliance_user_data` in addition to the read scope, so the cleanup key should carry both. Nothing other than the delete endpoints calls for the delete scope, so leave it off the exporter. Both scopes exist only on Compliance Access Keys (`sk-ant-api01-...`) created in claude.ai.